The project files have finished downloading, and a musician who wants a small gadget for his studio desk is unsure what comes next and whether he has to touch the device. In the cwc-makers plugin of the anthropics/claude-plugins-official repository, the second step of the `/maker-setup` command handles the Cardputer-Adv itself. Claude is told to invoke `m5-onboard`, the plugin's provisioning skill, and follow it to run this script from inside `build-with-claude/`:

```
onboard/scripts/onboard.py --apps buddy
```

The step also tells Claude to surface the download-mode button prompt to the user. The plugin's README calls that button press, on the back of the device, the one physical step of onboarding, and describes `m5-onboard` as the full playbook for detecting, flashing and installing. The musician should keep the device within reach for that prompt.